An issue in Canopy, the JIRA-like app specified by the build plan in Anthropic's archived riv2025-long-horizon-coding-agent-demo repository, has a `type` of Story, Bug, Task, Epic or Sub-task. Its `priority` is Highest, High, Medium, Low or Lowest. The `key` is generated (for example "CAN-123"), and the `summary`, which serves as the title, is required and limited to 255 characters. The `status` references a board column, and `storyPoints` is an optional estimate between 0.5 and 100.